Counting real value changes among older Security posture attestation events requires comparing `status` with `previous_status`. If the two match, as in the fields below, and `created_at` falls on or before October 23, 2026 (UTC), the event records a save that kept the same value, even though it is labeled `changed`. This applies to `org_security_control_attestation_updated` activities in the Activity Feed of Anthropic's Compliance API.

```json
"action": "changed",
"status": "completed",
"previous_status": "completed"
```